With a personal or service account API key whose scope is the organization, a Claude API request should state which workspace it is for. Applications built on the Anthropic Java SDK follow the same rule when they authenticate with a key of that kind. The workspace ID is sent as the value of a request header named `anthropic-workspace-id`.